**AWS SigV4 credential in Claude Tag**

An AWS SigV4 credential is Claude Tag's stored-key option for giving Claude access to AWS. Its alternative is an AWS role connection, which keeps no access key in Claude. With a role connection, Claude signs in to an IAM role in your AWS account using a short-lived identity token and makes calls with the role's permissions. Under either option, Claude calls AWS with `curl`, an AWS SDK, or the AWS CLI.